Five small services in five languages make up a ticket-resale marketplace, and all of them talk to Claude. The team lead is writing a checklist for getting a record of each Claude request into their monitoring tool and isn't sure what item one should be.

For OpenTelemetry tracing with the Anthropic SDK, item one is to install the latest SDK version or upgrade to it. Setup instructions exist for Python, TypeScript, C#, Go, Java, PHP, Ruby and Rust. The rest of that first step depends on the service. One that already uses the OpenTelemetry SDK needs nothing more installed at this point. One that doesn't also installs the OpenTelemetry SDK with a console exporter, which prints spans, the per-request records, so the team can see them before connecting an observability platform. In Python, the two commands are:

```bash
pip install --upgrade anthropic
pip install opentelemetry-sdk
```